**Q: Our repo already has agent instructions in `AGENTS.md`. I assumed Claude Code only looks at `CLAUDE.md`, so do I need to copy everything over?**

Copying isn't necessary. If a repo already has an `AGENTS.md`, Claude Code reads it, and it keeps doing so until you add a `CLAUDE.md` or a `CLAUDE.local.md`.

Pay attention to that condition, because either file changes the behavior. `CLAUDE.md` holds project instructions and `CLAUDE.local.md` holds your personal preferences, so even a personal file that you've listed in `.gitignore` ends the automatic reading of `AGENTS.md`.

To have Claude read both, import `AGENTS.md` into whichever file you add. Claude then gets the existing `AGENTS.md` instructions together with the new ones.